# Worked example: a repository task on Claude Code 2.1.309

A developer updates to Claude Code 2.1.309, Anthropic's agentic coding tool, and carries one change from worktree to review. Four behaviors differ from earlier versions.

**Creating the worktree.** The repository is a partial clone with a Bash sandbox configured. In 2.1.309, worktree creation and reuse no longer let git fetch objects on demand, so this partial clone fetches them first. Ordinary clones also lost the on-demand fetch.

**Reading a git error.** The developer's git is set to a language other than English, yet an error from a git command that Claude Code ran for itself appears in English. That holds on every platform in 2.1.309. On Windows, many of those commands also became faster.

**Editing with `sed -i`.** Claude proposes an in-place edit with `sed -i`. The developer gets the standard Bash prompt, not a simulated file-edit preview, and the command runs as written. The edit cannot be brought back with `/rewind`, which no longer restores it, as with other Bash edits.

**Running the review.** Typed on a terminal, `claude ultrareview` asks for workspace trust. Run from a script with no terminal, it refuses. The script therefore passes the flag, with the PR number first because `--trust-workspace` takes no value:

```bash
claude ultrareview 123 --trust-workspace
```

The number `123` is a sample PR number. Setting `CLAUDE_CODE_DISABLE_ULTRAREVIEW_TRUST_CHECK=1` is the alternative to the flag.